**Q: Equipment makers can put Presien's intelligence into their own software, correct?**

A: Correct. Through MCP, Presien is offering OEM partners the ability to embed its intelligence directly inside their own platforms. The OEM partners here are the manufacturers of excavators, mining trucks, bulldozers and other heavy machinery. The stated goal is a native experience without switching tools. Presien is a physical AI company that runs computer vision models on construction and mining machinery, and MCP is also how it connected its data infrastructure to Claude for its /loop platform.